Rocket, a website generator built on Claude, does not ask users to pick a model. CEO Vishal Virani said in Anthropic's case study: "Instead of giving a choice of model to the user and increasing the cost, we decided to use a combination of multiple models for different purposes to optimize cost and speed." Co-founder and COO Deepak Dhanak added that after thousands of experiments the company decided to be a deterministic platform, one with an opinion about which model to use and when.